**Looking for a "list runs" call after a reconnect**

A developer whose process restarted in the middle of a Claude Managed Agents (beta) session may search for an API call that returns the session's dynamic workflow runs. None exists. The set of open runs has to be rebuilt from event history instead: collect the `workflow_run_id` of every run that was created, then remove the ID of every run that ended, and whatever remains is still open. That history comes from listing the session's events with `types[]` set to `workflow_run.created` and `workflow_run.status_ended`.